**Q: Writing the dispatcher for a Claude desktop agent. How do I tell which action is being requested, and is it one action per response?**

With the computer toolset (`computer_toolset_20260801`) on the Claude API, dispatch on the block's `name`. Each call is a `tool_use` block named after the member tool, meaning the specific action: `screenshot`, `left_click`, `type`, `zoom` and so on. The block also carries `"toolset_name": "computer"`, which marks it as a computer use call. Trimmed to those fields, a click looks like this:

```json
{"type": "tool_use", "name": "left_click", "toolset_name": "computer"}
```

Don't assume a single action. One turn often contains several of these blocks, so loop over all of them and return one `tool_result` for each. Reading `input.action` applies only to the earlier `computer_20251124` tool.